**How the MCP Python SDK builds a tool definition**

The MCP Python SDK builds the tool definition that Claude reads from three parts of a tool's Python function. The function's name becomes `name`. The docstring, the text in triple quotes, becomes `description`. The inputs and their type hints, which say what kind of value each input takes, become `inputSchema`. In this function, those parts are `find_available_rooms`, the one-sentence docstring, and the inputs `day`, `hour`, and `people`.

```python
@mcp.tool()
async def find_available_rooms(
    day: date, hour: int, people: int = 1
) -> dict[str, Any]:
    """Find rooms that are available for one hour and seat enough people."""
    ...
```